Samir's approval script lets Claude edit files in Claude Code without asking. This morning, while the session was in plan mode, the script seemed to stop working for edits.

The script is a `PreToolUse` hook, a shell command that runs before the permission prompt. In plan mode, its `"allow"` has no effect on a file edit or any other call that isn't read-only. The call gets the same prompt, block, or approval it would get with no hook at all. The hook's output isn't discarded entirely, since Claude Code still applies any `updatedInput` that the hook returns.

`ExitPlanMode` is the exception. If the hook answers that tool with both `"allow"` and `updatedInput`, it still runs without a prompt.

For his hook's approvals to count on edits again, Samir can approve the plan or switch to another permission mode.